Someone outside a forecasting project cannot follow its parameter ids, Greek symbols, scenario codes, or mixture and component labels. To keep a report readable for that person, such names are confined to two places, the appendix and the parameter table, and each is paired with its plain name once. In the Summary and the narrative prose, a quantity is called what it is, a scenario is explained in a clause, and no model-invented name appears. The rule belongs to the style guide of Anthropic's Clinical Trial Forecast skill in the anthropics/life-sciences repository.